An open-source maintainer runs a Model Context Protocol (MCP) tool that adds contributors to a credits page. It needs a GitHub username that callers rarely supply, and so far she returns an error telling people to try again.

Elicitation, a request for user input, fits here. Under the MCP 2026-07-28 specification it travels through Multi Round-Trip Requests (MRTR): her server replies with an `InputRequiredResult` whose `inputRequests` map contains this entry:

```json
"github_login": {
  "method": "elicitation/create",
  "params": {
    "mode": "form",
    "message": "Please provide your GitHub username",
    "requestedSchema": {
      "type": "object",
      "properties": { "name": { "type": "string" } },
      "required": ["name"]
    }
  }
}
```

The client prompts the user, then retries the call with an `InputResponses` entry under the same key:

```json
"github_login": {
  "action": "accept",
  "content": { "name": "octocat" }
}
```

The `content` object supplies the `name` that `requestedSchema` marked as required.